Running `mkdir` for `/workspace` fails on macOS, where the root volume is read-only. For a self-hosted Claude Managed Agents (beta) worker, make the directory `~/workspace` instead. Don't pass a path with a literal tilde as the working directory, since the SDK leaves `~` unexpanded. Run `echo ~/workspace` and use its output wherever `/workspace` would have gone.